The `ReviewExpiryDays` clock in an Enterprise Frontier Safeguards (EFS) S3 bucket starts when a review file is written or replaced. It covers cases, summaries, notices and the customer's responses, and in fact every object whose name begins with `review-`; a summary goes sooner if `TranscriptsExpiryDays` is shorter. The default is 2555 days, about 7 years, and the maximum is 9999. Expired, replaced or deleted files persist as noncurrent versions for the same number of days again, capped at 3 for a summary. Deleting all versions removes a file at once. A lower number can expire existing files and remove earlier versions.